**I see two SFTP errors when Claude Desktop sets up SSH hosts, one "unavailable" and one "not started". Same fix?**

They call for different steps. Both codes appear under **View details** when setup on the host fails in an SSH remote session.

For `[SFTP_UNAVAILABLE]`, enable `Subsystem sftp` in the host's `sshd_config`.

For `[SFTP_NOT_STARTED]`, shown with `SFTP doesn't start on <host>`, you first need to see what is in the way. Open a terminal on the device that runs Claude Desktop and run `sftp` against the same host to find what stops it. After that, check the settings and files that the error message names.